**Could I pull in a third-party library to tidy up one of the scripts in the single agent loop kit's skill folder?**

Not under the kit's rules. The CLAUDE.md in anthropics/single-agent-loop-kit says that the scripts in `skill/scripts/` stay dependency-free. Its reason is how the skill travels: the kit's Claude Code skill gets copied into other repositories on its own, without the rest of the kit. That is the normal way to apply the kit to your own system, since the skill belongs in your agent repository. A change to those scripts should therefore add no dependencies.